A vice president at an advisory boutique is rolling out the Investment Banking plugin from Anthropic's anthropics/financial-services repository to his deal team. He asks what happens if an analyst requests an anonymous one-page company profile but forgets to say which company it covers.

The answer is in the file behind the `/teaser` command, plugins/vertical-plugins/investment-banking/commands/teaser.md. It instructs Claude to load the plugin's `teaser` skill, which handles anonymous one-page company teasers, and to create a blind teaser (one that leaves the company unidentified) for the specified company. It then covers both cases:

```
If a company name is provided, use it. Otherwise ask the user for the company details to anonymize.
```

An analyst who supplies a name has Claude work from that name. One who runs `/teaser` alone is asked by Claude for the company details that need anonymizing.